**After a server reboot, do I really have to set the tunnel token again? I exported it once during install and thought Compose would hang on to it.**

You do have to set it again. When you deploy MCP tunnels for Claude Platform (research preview) with Docker Compose, the compose file takes `TUNNEL_TOKEN` from the host's environment and defines no default value for it. One export at install time therefore doesn't cover you later: repeat it after a reboot, and in each new shell you open. On an install with programmatic access, where the setup component authenticates through Workload Identity Federation, that looks like this:

```bash
export TUNNEL_TOKEN=$(sudo cat data/tunnel-token)
docker compose up -d
```

On a manual install, export the token that you copied from the Claude Console.